For the onboarding guide of a print shop's job-quoting agent, a developer writes, "Our model calls go to Microsoft, so Anthropic has no part in them." A colleague asks whether that sentence is right.

Only the first half holds. When Microsoft Foundry is the inference provider (the service that answers model calls) for self-hosted Claude Managed Agents, the server connects to Microsoft Foundry and not directly to Anthropic. Anthropic still operates the model and processes the calls.

The guide can also state what those calls carry. They include the `User-Agent` header, which names the server software and version, and the body field `metadata.user_id`, which defaults to `cma-server`. They never include `anthropic-managed-agents-session-id`, `anthropic-managed-agents-agent-id`, or `anthropic-managed-agents-environment-id`. The server sends those three ID headers only when the Claude API is the inference provider.